**Diagnosing an app authentication failure at `auth.claude.com`**

Where you look after `auth.claude.com` fails to authenticate your app depends on the endpoint. In the Claude Platform OAuth beta, a PAR (pushed authorization request) or token call fails if the client ID isn't recognized or the signed client assertion JWT doesn't pass a check, and **Client authentication history** in the Claude Console names that check. Revocation calls leave no entry in the history, which means comparing the assertion with its required claims yourself. All three endpoints label the failure `invalid_client`.